A recently added holding can shrink the stretch of history that a current portfolio and a proposed portfolio have in common, and the advisor is told how short that shared window has become. The figures cover only periods with history for both books, along with the gap between the two. This is the "Performance comparison" in the drift-analysis template of the portfolio-rebalance-review skill in Claude for Financial Advisors, which appears only if the advisor requested it and the proposed book had been saved.